**From a spoken request to finished work in the same Claude chat**

"I'm meeting a customer tomorrow. Find my notes from our last few calls and make me some slides." Spoken to Claude after starting a voice conversation in a chat, a request like this sets Claude to work while the user goes on talking. Claude reports results along the way, and the completed work opens in that chat. Such work uses up plan limits, possibly faster than ordinary voice conversation. Offered on Pro, Max, Ultra, and Team, but not on Free, Enterprise or Claude for Apple Watch, this is a task in voice mode.